**Our shared helper prepends `anthropic.` to every model name whenever the target is AWS. Should it do that for Claude Platform on AWS too?**

It shouldn't. The `anthropic.` prefix belongs to Amazon Bedrock model IDs. Claude Platform on AWS takes the bare first-party model strings with no provider prefix, such as `claude-sonnet-5-6` or `claude-opus-5-6`. Change the helper so it distinguishes the two services, since "AWS" alone doesn't tell you which format applies.

In Python, a Claude Platform on AWS request passes the ID unchanged:

```python
from anthropic import AnthropicAWS

client = AnthropicAWS()
client.messages.create(
    model="claude-sonnet-5-6",
    max_tokens=512,
    messages=[{"role": "user", "content": "Name three prime numbers."}],
)
```

That client reads `AWS_REGION` and `ANTHROPIC_AWS_WORKSPACE_ID` from the environment.